**Q: All I want is a summary of a long PDF. My understanding is that the PDF Viewer plugin's viewer is the wrong tool for that. True?**

True. The `/pdf-viewer:open` command, in the PDF Viewer plugin from Anthropic's anthropics/knowledge-work-plugins repository, tells Claude explicitly not to open the viewer when a user just wants a summary or text extraction. Claude is directed to use its native Read tool on the PDF path instead.

The command gives its reason in one sentence: "The viewer is for interactive, visual workflows." The plugin's README describes those workflows as seeing the document, marking it up and downloading an annotated copy, and it adds that Claude can read PDF files natively, which is faster for pure ingestion.